**A code in Word and a code in the browser**

On her first day, a grant writer named Lena is told to connect the Claude add-in in Word to her employer's organization, which manages Claude for Microsoft 365 from the Enterprise Admin Console. A code appears and she doesn't know what it's for.

Selecting "Log in" shows that code and opens a browser page. If nothing opens, she selects "Continue in browser". The page may then ask for several things:

- If it asks her to sign in to Claude, she uses her work email.
- If it displays the add-in's code, she selects "Connect".
- If it asks for a code, she enters the add-in's code and selects "Connect".
- If it asks for an organization, she picks her employer's, which shows "Enterprise 3P" under its name.

Should the page display a different code from the add-in's, Lena closes the page and tells her admin.